# Support conversation: my JSON extraction broke after adding fallbacks

**Developer:** I use structured outputs on the Claude API with a `fallbacks` list, the server-side fallback beta. The fallback model stopped returning my format. My entry sets only `output_config.effort`.

**Support:** Which beta header do you send?

**Developer:** `server-side-fallback-2026-06-01`.

**Support:** On that beta, an entry's `output_config` replaces the request's entire object, so leaving out `format` clears the format. Repeat `format` in the entry, or move to `server-side-fallback-2026-07-01`, where the two objects merge field by field. There the format carries over unless the entry sets `output_config` or `format` to `null`.

**Developer:** Some requests also return a refusal, though I list three models.

**Support:** All three may have declined, but a list can also end early in two ways. One is a refusal in an excluded category, from the requested model or any fallback model: it is returned and no further model is tried. The other involves your schema. The API may accept a schema that it can't enforce on a fallback model, and then it attempts neither that model nor the entries after it. Any request with a schema might get no fallback, so keep handling refusals.

**Developer:** Last one: my parser fails on streamed responses.

**Support:** When the refusal lands partway through a stream, incomplete JSON can precede the `fallback` block. Parse only the last `text` block instead of joining them all. If you later adopt the tool runner, note that it works with `fallbacks` when not streaming, while a stream can fail after a fallback.